The `breakdown-diagnosis` skill in Claude for Manufacturing has no required connector, and it runs usefully with no sensor data and no connector at all. When a CMMS (computerized maintenance management system) connector is connected, the skill reads assets, maintenance history and PM (preventive maintenance) plans from it. Limble, added through `custom-connector`, is the worked example of such a connector. The skill also reads historian sensor exports, photos and manuals from Microsoft 365.